Retrying has little effect when a job-posting extractor must return a salary and the posting names none. With Claude API structured outputs, sending the request again rarely fixes input that lacks a required value, or a case that the JSON schema has no way to express. Those requests belong in a log or with a person. The preventive step is to give each possible reply a place in the schema, and for any value the prompt allows to be missing, that place is `null`.